# Design note: Claude Code modes and isolation by stage of work

This note assigns a Claude Code permission mode, the setting that governs when Claude asks before acting, to each stage of a project and records the isolation each one needs.

| Stage | Mode | Isolation |
| :- | :- | :- |
| Exploring before any change | `plan` | None |
| Sensitive work or unfamiliar code | Manual (`default`) | None |
| CI checks | `dontAsk` | Only what the CI runner provides |
| Fully unattended runs | `--dangerously-skip-permissions` | Container, VM, or the sandbox runtime, required |

**Attended stages.** Developers explore with `claude --permission-mode plan`. They use `claude --permission-mode default` when they want to answer each permission prompt themselves. Those on macOS, Linux, or WSL2 who want fewer prompts in Manual mode can enable the Bash sandbox's auto-allow mode from a settings file by setting `sandbox.enabled` and `sandbox.autoAllowBashIfSandboxed` to `true`, as an alternative to `/sandbox`. Some commands will still prompt.

**CI.** Nobody is present to approve calls, so `dontAsk` denies those that need approval while pre-approved tools run:

```bash
claude -p "run the test suite" --permission-mode dontAsk --allowedTools "Bash(npm test)" "Read"
```

**Fully unattended runs.** The command is:

```bash
claude -p "<prompt>" --dangerously-skip-permissions
```

Besides the mandatory isolation, Linux and macOS hosts must run it as a non-root user. A few calls would prompt even in this mode, and a `-p` run denies them.

**Limit.** Neither unattended mode carries over to cloud sessions through settings files, because cloud sessions ignore both modes from that location.